A contract developer is hand-writing a chat button for forwarding bug reports in a demo mail client. He needs to declare its label and inputs, including one limited to fixed choices.

In Anthropic's Email Agent Demo, an action template imports three types from `"../types"` and exports `config`. The `id` is kebab-case and user-specific, `name` is for UI display, `description` explains the operation, and the emoji `icon` is optional. In `parameterSchema`, each property has a type (string, number or boolean), a description, an optional `enum` to restrict values and an optional `default`. The `required` list names mandatory parameters.

```typescript
import type { ActionTemplate, ActionContext, ActionResult } from "../types";

export const config: ActionTemplate = {
  id: "forward-bugs-to-engineering",
  name: "Human Readable Name",
  description: "What this action does",
  icon: "📨",
  parameterSchema: {
    type: "object",
    properties: {
      paramName: {
        type: "string",
        description: "Parameter description",
        enum: ["option1", "option2"],
        default: "option1"
      }
    },
    required: ["paramName"]
  }
};
```